# How to close out a reg-gap-analysis run

These steps cover the end of a run of the reg-gap-analysis skill, part of the ai-governance-legal plugin in Anthropic's claude-for-legal repository. The skill checks an AI regulation against a team's governance posture and drafts a remediation plan.

1. **Keep the saved file.** The skill tells Claude to save its output as a dated markdown document.

2. **Keep it even when nothing is wrong.** Claude is instructed to write the document even if the conclusion is "no gaps, we're compliant." The skill gives two reasons: the document is useful evidence that the team looked, and it is a useful baseline when the regulation is amended.

3. **Check the citations before relying on them.** The skill warns that an AI model generated the citations and that they have not been verified against primary sources. Run every statute, regulation, delegated act, guidance document or case through a legal research tool, such as Westlaw, CourtListener or the firm's platform. Confirm three things: accuracy, currency and subsequent history.

4. **Pick a next step.** Claude ends with a next-steps decision tree, following the `## Outputs` section of the plugin's CLAUDE.md configuration file. There are five default branches: draft the X, escalate, get more facts, watch and wait, and something else. These are a starting point and not a lock-in, so Claude customizes them to what the run just produced. The lawyer chooses among them.

5. **Track the fixes.** The remediation plan table inside the document becomes a tracker. Update the status of each item as it closes.